**Objects in the new bucket don't prove the old one is finished**

Seeing objects land in your new Amazon S3 bucket doesn't mean that the previous bucket has stopped receiving writes. For some time, fresh Sealed Safety Data may continue to be delivered to the previous one, so deleting it or revoking Anthropic's access too soon puts that data at risk of loss. The cause is the delayed effect of changing customer-owned storage for a workspace on Enterprise Frontier Safeguards (EFS), a beta feature.